**Do and avoid: testing and assigning Claude models and effort levels**

This reference card is for teams reducing latency on the Claude API. Effort is the setting for how many tokens a Claude model spends; the prompt cache holds a conversation's prefix so that later calls can reuse it.

| Situation | Do | Avoid |
|---|---|---|
| Timing a candidate model | Apply its breaking changes first, in a test runner or behind a flag | Timing it in a form that would never ship |
| Deciding how far to migrate | Run the full migration for the model you adopt | Fully migrating to every candidate |
| Serving varied traffic | Give each kind of traffic its own model, fixed for the whole conversation | Switching models inside one conversation |
| Timing effort levels | Alternate the levels in time | Finishing all runs of one level before the next begins |

**Why the first two rows hold.** A benchmark says something about production only if the candidate runs the way it would ship. Breaking changes are part of that, so they come before the stopwatch. The rest of the migration work can wait until a model has been chosen.

**Why the third row holds.** Routing between conversations lets short requests and demanding ones run on different Claude models. Routing within a conversation starts the prompt cache over at the switch. For many pairs of models, it also drops the thinking that the first model had produced.

**Why the fourth row holds.** Response times vary with traffic load, time of day and the network. Interleaving spreads those conditions across all the levels on the eval.